A developer with a quiz generator on Claude Haiku 4.5 wants the model to reason through math questions. She copies `{"type": "adaptive"}` from a newer project into the Messages API `thinking` field and gets a 400 error. Claude Haiku 4.5 and Claude Opus 4.5 do not support adaptive thinking, the mode where Claude determines how much to think.

On these two models, thinking is off when the field is left out, and `"disabled"` is accepted as an explicit off setting. The only way to get thinking is extended thinking, selected with `"enabled"`, in which Claude thinks against a token budget. The `budget_tokens` field is required, and the number here is an example:

```json
{"thinking": {"type": "enabled", "budget_tokens": 8000}}
```

Extended thinking is deprecated as a feature, and models such as Claude Haiku 5.5 return a 400 error for `"enabled"`.